Creating a memory store is POST /v1/memory_stores, and listing stores is GET on that path. Fetching one store is GET /v1/memory_stores/{memory_store_id}, and updating it is POST there. In the Anthropic Go SDK these four requests map to `New`, `List`, `Get` and `Update`, which sit with `Delete` and `Archive` on the beta service `client.Beta.MemoryStores`. Memories and memory versions have their own sub-services, `client.Beta.MemoryStores.Memories` and `client.Beta.MemoryStores.MemoryVersions`.

```go
// newParams is an anthropic.BetaMemoryStoreNewParams
store, err := client.Beta.MemoryStores.New(ctx, newParams)

// updateParams is an anthropic.BetaMemoryStoreUpdateParams
updated, err := client.Beta.MemoryStores.Update(ctx, memoryStoreID, updateParams)
```